**How to deny reading `./.env` in the RBAC group default Claude Code managed settings**

This how-to uses curl to write the default Claude Code managed settings for a Claude Enterprise organization through the Claude Code Managed Settings API, which is in beta.

1. Obtain an organization-level Admin API key with the `write:claude_code_managed_settings` scope and place it in the `ANTHROPIC_API_KEY` environment variable.
2. Send the request:

```bash
curl https://api.anthropic.com/v1/organizations/claude_code/managed_settings/rbac_group_default \
    -H 'Content-Type: application/json' \
    -H 'anthropic-version: 2026-10-21' \
    -H 'anthropic-beta: ce-claude-code-managed-settings-2026-10-06' \
    -H "Authorization: Bearer $ANTHROPIC_API_KEY" \
    -d '{
          "settings": {
            "permissions": {
              "deny": [
                "Read(./.env)"
              ]
            }
          }
        }'
```

3. Read the response. A successful call returns a `BetaClaudeCodeRBACGroupDefaultManagedSettings` object. The documented 200 response contains `settings`, a `type` of `"claude_code_rbac_group_default_managed_settings"` and an `updated_at` timestamp.

Two of the headers differ in status. The `anthropic-version` header is an optional string, and `2026-10-21` is the value used in the call above. The `anthropic-beta` header with `ce-claude-code-managed-settings-2026-10-06` is required on every request.

The body sent here is the whole default document, and it replaces any stored document. If other default settings should remain in force, include them in the same `settings` object next to the `permissions` block.